**Q: My helper loops over every entry in `tools` and adds `strict: true`. It worked until I added computer use, and now the Claude API rejects the request. What happened?**

The computer use toolset entry, `computer_toolset_20260801`, doesn't accept `strict: true`. The browser use toolset entry, `browser_toolset_20260801`, has the same restriction. A request that sets the flag on either of these entries is rejected, which matches what you are seeing.

The flag enables strict tool use, which makes Claude's inputs for a tool follow that tool's JSON Schema, and it works on tool definitions such as your own with a `name`, `description` and `input_schema`. Change the helper so that it skips those two toolset entries.